**I want to build a managed agent on Claude Mythos Preview and have its model requests served from the US. Is that possible, and where?**

You can do it on the first-party Claude API, which is the only platform offering data residency for Claude Mythos Preview. There it covers both Claude Managed Agents and the Messages API. For the agent, pin `inference_geo` to `"us"` in its model configuration; that setting fixes the geography serving model requests for sessions that run the agent. For direct Messages calls, pass `inference_geo` on the request or rely on a workspace default.

Neither cloud platform includes this model for data residency. Claude Platform on AWS leaves out Claude Mythos Preview, and so does Claude Models on Google Cloud (Anthropic managed), even though the latter supports Claude Mythos 5.2, Mythos 5.1 and Mythos 5.